**I passed `--permission-prompts none` yesterday and figured Claude Code would remember it. Today's run is waiting on prompts again. Isn't it sticky?**

It isn't. The `--permission-prompts none` flag applies to a single Claude Code run, so you have to pass it again on each `claude -p` command that needs it.

For behavior that carries into later runs, use a setting: set `permissions.denyInsteadOfPrompting` to `true` in your user settings or managed settings. With that in place, calls that would wait on a permission prompt are denied in subsequent runs too. Without either the flag or the setting, a run that has a permission host, such as an Agent SDK `canUseTool` callback, waits for that host to answer each request.